An IT administrator already pushes Claude Code settings to every developer machine. The engineering director now wants the same written instructions loaded in all projects, and the administrator would rather not package and ship another file.

The `claudeMd` key fits. It carries CLAUDE.md-style instructions, the text Claude Code loads as memory, inside managed settings, so no separate file is deployed. Claude Code treats the text as a managed memory entry and loads it ahead of user and project CLAUDE.md files.

```json
{
  "claudeMd": "# Engineering rules\n\n- Always run make lint before committing.\n- Never push directly to main."
}
```

The key is unset by default, and its scope is managed settings only, meaning what the organization deploys, such as `managed-settings.json`. It does not belong in a developer's `~/.claude/settings.json` or a repository's `.claude/settings.json`.